**Q: What is Adspirer Social Ads? Is it something Anthropic built?**

No, Adspirer makes it. Adspirer Social Ads is a plugin listed in the Claude marketplace, and its purpose is to let you run Meta Ads, meaning Facebook and Instagram advertising, and TikTok Ads from inside Claude. The connection to those ad platforms goes through Adspirer's hosted Social Ads MCP server. Meta and TikTok are the two platforms the Adspirer Social Ads listing covers, and the plugin bundles skills, slash commands and an agent for working with them.